**Q: What does true/false/null mean on the featured skills default for Claude Science in the compliance feed?**

The update type is `claude_science_featured_skills_default_changed`, an entry in the `updates` array of a `ClaudeOrganizationSettingsUpdated` activity returned by the Claude API's `GET /v1/compliance/activities`. It records a change to the organization-wide default for featured skills in the standalone Claude Science desktop app.

With `true`, featured skills that aren't set individually are on for members, and with `false` they aren't. Null means there's no organization-wide default, so the plan default governs. In `current_value`, null tells you this change removed the default. In `previous_value`, it tells you none had been set before the change.